**`content is not None`: the guard on rewriting history**

`compaction_block.content is not None` is the Python condition that confirms a summary exists after a paused threshold compaction, the Claude API beta (`compact-2026-01-12`) that condenses older context at a token threshold. Only when it holds should the message history be replaced. When `content` is `None`, no summary was generated, and the application continues the request with its full history. Below, `messages_after_compaction` is the block followed by the kept turns.

```python
if compaction_block is not None and compaction_block.content is not None:
    messages.clear()
    messages.extend(messages_after_compaction)
```